**I was going to keep an allowlist of models that accept `eager_input_streaming` and strip the field for the rest. What belongs on it?**

Skip the allowlist, because fine-grained tool streaming is available on every Claude model. The feature, which streams a tool's input unbuffered as it is generated, depends on two settings and not on the model: `eager_input_streaming` set to `true` on the user-defined tool, and streaming enabled on the request. In the Python SDK:

```python
import anthropic

client = anthropic.Anthropic()

with client.messages.stream(
    model="claude-opus-5-6",
    max_tokens=1024,
    tools=[{
        "name": "get_weather",
        "description": "Get current weather for a city",
        "eager_input_streaming": True,
        "input_schema": {
            "type": "object",
            "properties": {"city": {"type": "string"}},
            "required": ["city"],
        },
    }],
    messages=[{"role": "user", "content": "Weather in Lisbon?"}],
) as stream:
    for event in stream:
        print(event.type)
```

Changing the model to `claude-sonnet-4-6` needs no edit to the tool definition. Whichever model you pick, the input may arrive as partial or invalid JSON, so guard the parse.